# Glossary: terms used with Claude's preserved thinking

**Preserved thinking.** A stable Claude Platform feature in which the thinking in a conversation depends on what was sent before it. The supported models are `claude-fable-5-2`, `claude-mythos-5-2`, `claude-fable-5-1`, `claude-mythos-5-1`, `claude-opus-5-6`, `claude-opus-5-5`, `claude-sonnet-5-6`, `claude-sonnet-5-5`, and `claude-haiku-5-5`.

**Prefix check.** The check a request fails when a change to the system prompt, the tools, or an earlier message has made later thinking invalid. A request that fails it can get a 400 error.

**Append-only update.** The habit that avoids that failure. Everything already sent stays as it was, the new instruction or context is added at the end of the conversation, and it remains there on later requests.

**`signature`.** The field of a thinking block that holds the reasoning in encrypted form. Because of it, a thinking block whose text is empty is still complete. An application returns each response's whole `content` array in its original order, empty blocks included. Serializers, filters, and stream parsers can break this. A turn that holds a `fallback` block follows a separate rule.

**`tools`.** The request parameter that lists tool definitions. It precedes all of the conversation's thinking, so adding, changing, or removing an entry invalidates the thinking already there. Rewording a single sentence in a description counts as a change. Deferred tools are the exception.

**`tool_choice` of `none`.** The setting that turns tools off for one request while `tools` is sent exactly as before:

```json
{ "tool_choice": { "type": "none" } }
```